A logistics company runs route-planning workers in two Microsoft Entra tenants, one left over from a merger. The platform engineer wants workers in both to call the Claude API without stored keys. He wonders how to point Anthropic at Entra's signing setup, and whether one configuration covers both tenants.

In Workload Identity Federation, a federation issuer is the Anthropic record for the party that issues the workload's tokens. For Microsoft Entra ID, that record should use discovery mode:

```json
"jwks": { "type": "discovery" }
```

Discovery is the right choice because Entra publishes an OpenID Connect (OIDC) discovery document at the tenant-specific issuer URL, which for v2.0 tokens is `https://login.microsoftonline.com/<TENANT_ID>/v2.0`.

One record does not stretch across tenants. Every Entra tenant that gets federated needs an issuer record of its own, so this engineer creates two.